**Q: A few teammates want a copy of our admin key with `write:claude_tag` so they can tweak Claude's Slack setup themselves. It's only configuration, so is sharing it low risk?**

No, keep the number of holders small. An Enterprise Admin API key with `write:claude_tag` can add code to Claude's sessions. It does so by adding a plugin to a Claude Tag Bundle, the object that gives Claude tools in the Slack channels and workspaces it's attached to. An added plugin's hooks and MCP servers run in the sessions that use that Bundle.

The key needs no second scope to do this, so withholding other scopes doesn't block it. Limit who holds such a key. This applies to the Claude Tag API, a beta for Claude Enterprise organizations only.